**A sponsorship review that reads like a text message**

A sports agency runs athletes' sponsorship agreements through Claude Opus 5.6 on the Claude API. Emails and recaps come back pleasantly short, but one review of a long endorsement deal gives the exclusivity terms a single line.

Claude Opus 5.6 writes more concisely than Claude Opus 5.5, and in rare cases it is too terse for detailed work like legal review. For the agreement-review feature, the developer can add Anthropic's full-detail text to the system prompt:

```text
Do not set yourself a word, page or item target. Keep each point tight, but never shorten the work by leaving points out: the reader uses it as the full record and will not re-read the sources, so anything omitted is lost to them. Keep any summary short and let the body run as long as the material needs.
```

It should not become a default across the app, since responses grow longer and cost more. The email and recap features keep their existing prompts. The edit belongs in new conversations only, because changing a system prompt mid-conversation can return a 400 error.